Yoav Orlev, Head of Product at the vibe-coding platform Base44, suggested in Anthropic's July 2026 customer story that Claude models earlier than Claude Fable 5 couldn't be trusted with work on the platform's core. Most of the time, he said, they took "a naive approach" to deciding what to do next. Stuck on an error, such a model kept working the spot in front of it rather than searching for a fix that probably already existed elsewhere in the code.